**Claude Code: origin and uses inside Anthropic**

Claude Code is an agentic coding solution that Anthropic originally built to support developer productivity within the company. By the time of Anthropic's September 29, 2025 article "Building agents with the Claude Agent SDK," it had become, in Anthropic's words, "far more than a coding tool." Anthropic reported that it had been using Claude Code for deep research, video creation and note-taking, among other non-coding applications, and that the tool had begun to power almost all of its major agent loops.